# Design note: which model carries background tasks in Claude Code on Amazon Bedrock

Alongside the main conversation, Claude Code makes requests for background tasks, of which session title generation is one example. These belong to the small/fast model, ordinarily a Haiku-class model. On Amazon Bedrock the choice is shaped by which models an account may have enabled.

**Starting point.** On the Invoke API, the default Sonnet model does the background work, since Haiku may not be enabled in a given account or region. A session that uses only Mantle sends the same work to its primary model.

**An explicit primary model takes over.** Choosing a primary model through the `--model` flag, the `ANTHROPIC_MODEL` environment variable or the `model` setting moves background tasks onto that model. The same happens with `ANTHROPIC_DEFAULT_MODEL`, provided Claude Code starts the session on the model it names.

**An Opus pin alone is treated the same way.** When `ANTHROPIC_DEFAULT_OPUS_MODEL` is set and `ANTHROPIC_DEFAULT_SONNET_MODEL` is not, Claude Code counts that as a selection. An account that directs its own Opus version might not have the built-in Sonnet model enabled, so that model isn't a safe assumption.

**Example with Haiku 5.5.** On the Invoke API, Claude Code v2.1.293 or later runs Haiku 5.5 when you supply its Anthropic model ID:

```bash
claude --model claude-haiku-5-5
```

Because this selects the primary model with `--model`, background tasks in that session use Haiku 5.5 too.